**Five mistaken beliefs about the Inference hooks settings page**

Claude Enterprise administrators use this page to connect an AI security server, which allows or denies what members send to Claude. These assumptions lead them wrong.

**"Recent errors will show me the prompt that failed."** Entries never contain request content or the endpoint URL. They give the time, an error type and a category. A `DlpWebhookStatusError` entry can add the returned status and the request body size, for example `HTTP 413` · `1.3 MB`.

**"I can read yesterday's errors tomorrow."** The list holds the 10 most recent failures and empties an hour after the last one.

**"Every `webhook_error` is my server's fault and counts toward the circuit breaker."** The category means a problem with the endpoint or the connection to it. `DlpWebhookTransportError`, a failed or dropped connection, can come from a network problem on Anthropic's side. `DlpWebhookBlockedError` means that no request was sent, because the URL isn't `https://` on port 443 or can't be parsed. Neither counts toward the breaker, which stops enforcement after sustained failures. Nor does `DlpWebhookRelayError`, the `relay_error` for failures inside Anthropic's systems.

**"Block rate has vanished, so something broke."** That figure, denials as a share of verdicts, is shown while the rollout percentage is below 100. Likewise, an **Endpoint status** of Not configured means that no endpoint is saved yet; the other values are Healthy, Tripped and Not enforcing.

**"An empty Custom blocked prompt message adds nothing to the error."** Without custom text, a built-in default tells the denied user to contact their administrators. Switch the appended message off if users should see the server's `deny_reason` alone.